A security reviewer is asked to sign off on letting an operations team use Claude inside Excel. The team lead argues that hidden instructions in a spreadsheet are a theoretical worry and that staff can accept whatever the assistant proposes to save time.

The reviewer has grounds to disagree. Testing has identified scenarios where Claude for Excel can be manipulated to extract sensitive information, modify critical data or perform destructive actions if it is allowed to act without verification. The manipulation comes from prompt injections, hidden instructions that external files such as downloaded templates, vendor files and data imports can contain.

Her guidance to the team follows from that condition about verification. Staff should use the add-in only with trusted spreadsheets, carefully review each confirmation shown before a risky operation runs, and always review changes before finalizing their work.